Ciphertext is all that Cloudflare's edge servers and the cloudflared connector see when they relay payloads for an MCP tunnel on Claude Platform, a research preview feature. That holds even though the tunnel's WebSocket stream is plaintext, because a second handshake takes place within it between Anthropic's back end and the routing proxy you run. You alone hold the private key for the server certificate used there, which shuts out the transport provider. Inside your network, request payloads first become readable at the proxy, where this layer ends. The layer is called inner TLS.